# Defining tools with `@beta_tool` in the Anthropic Python SDK

A tool is a function that Claude can ask an application to call. In the Anthropic Python SDK, any Python function becomes a tool when it carries the `@beta_tool` decorator:

```python
from anthropic import beta_tool

@beta_tool
def sum(left: int, right: int) -> str:
    """Adds two integers together.
    Args:
        left (int): The first integer to add.
        right (int): The second integer to add.
    Returns:
        int: The sum of left and right integers.
    """

    return str(left + right)
```

Applications on the async client use `@beta_async_tool` in its place and declare the function with `async def`.

The decorator inspects the function's arguments and docstring and extracts a JSON schema representation from them. For `sum`, the tool's `name` is `"sum"` and its `description` is "Adds two integers together." The `input_schema` has `"type": "object"` and two integer properties, `left` and `right`, whose descriptions come from the `Args:` section. Both appear in `required`, and `"additionalProperties"` is `false`.

A decorated function can be used in two ways. Developers who want to implement calling the tool themselves pass it in the `tools` list of `client.beta.messages.create()`. The alternative is the tool runner, `client.beta.messages.tool_runner()`, which calls `@beta_tool()` tools automatically. It returns a `BetaToolRunner`, an iterator whose every iteration yields a new `BetaMessage` from one API call:

```python
runner = client.beta.messages.tool_runner(
    max_tokens=1024,
    model="claude-sonnet-5-6",
    tools=[sum],
    messages=[{"role": "user", "content": "What is 9 + 10?"}],
)
for message in runner:
    print(message)
```